**Setting up the weekly memo without writing code**

Turning the research desk into something that produces a weekly memo takes two steps in the console and no stub implementation: choose **Create weekly memo** under **Deployments**, then press **Run now**. Because the deployments feature is a research preview, errors are possible; a 4xx response means the request shape in `src/lib/preview.ts` should be compared with the current documentation. These steps make up Act 6, titled "The standing desk", of Anthropic's Research Desk workshop for Claude Managed Agents, found under `research-desk` in the anthropics/cwc-workshops GitHub repository.